Version 3.27.0 of the Anthropic Java SDK is pinned in the Claude API quickstart, and the number is identical in the Gradle and Maven build files. A developer who wants to compare that pinned number with the current release looks it up on Maven Central. The SDK is listed there under the artifact `com.anthropic/anthropic-java`.

```kotlin
implementation("com.anthropic:anthropic-java:3.27.0")
```